Support representatives at a travel company spend much of each shift looking up procedures and polishing replies in languages that are not their first. Their team lead asks whether a model can work beside the staff and ease that load. At the cryptocurrency exchange Coinbase, that role belongs to the agent assist tool, which is powered by Claude and built for human support agents. Anthropic's case study says the tool helps those agents draft responses, explain procedures, and access relevant information. On the language burden, Varsha Mahadevan, Senior Engineering Manager at Coinbase, noted: "It's highly efficient to not spend time or effort refining responses in multiple languages for the customer."